**Environment variable, client option, or system property: one destination**

An API key can reach an Anthropic SDK client through `ANTHROPIC_API_KEY` or through the client's key option, such as `option.WithAPIKey` in Go. Java adds the `anthropic.apiKey` system property next to `apiKey` on its `AnthropicOkHttpClient`, `AnthropicOkHttpClientAsync`, and `AnthropicBackend` builders. With Claude API version `2026-10-21`, each of these routes ends in `Authorization`. Auth tokens already used that header, through `AuthToken` in C#, `authToken` in PHP, Java, and TypeScript, `auth_token` in Python, and `auth_token:` in Ruby.